**Is there anything in the Claude marketplace for running a help desk on Zoho?**

Yes. The Claude marketplace lists a plugin called Zoho Desk, described as "Zoho Desk MCP for Customer Support Automation". Its stated purpose is to automate Zoho Desk customer support workflows, and it does this through MCP tools, which are named operations that the plugin makes available to Claude. According to the listing, those tools are for managing three kinds of things: tickets, contacts and knowledge base articles. The listing names 24 tools in all, among them createTicket, sendReply and searchContacts, and it has an "Add to Claude" link for adding the plugin.